**Message threads: which compaction is accepted**

Message threads in Claude Platform exclude on-demand compaction, the beta feature (header `compact-2026-09-04`, select models) in which a request with the `compaction` parameter returns a summary instead of a reply. What a thread does accept is one form of threshold compaction, meaning compaction at a token threshold. That support is stated for three platforms:

- the Claude API
- Claude Platform on AWS
- Claude in Microsoft Foundry

An application built on threads can't pick its own moment to send a `compaction` request for the thread.